**Q: I assumed Zapier was a tool built mainly for programmers. Is that right?**

No, its focus is on people who are not technical. For over a decade, Zapier has let non-technical users create automation workflows that handle repetitive tasks. Reid Robinson, Zapier's Lead Product Manager of AI, put it this way in Anthropic's Claude Enterprise case study: "Zapier, at its core, is about enabling non-technical people to build things they didn't think possible."

Robinson added that the company has always had a mentality of helping people become builders who see opportunities to build robots for themselves, their company and their customers. The case study says this history of democratizing technology positioned Zapier to embrace generative AI both internally and for its customers.